**How to backfill a quarter of history from the Claude Code Analytics API**

A trend chart of individual and team productivity needs past days, and so does an executive dashboard on development velocity or an ROI case for expanding Claude Code adoption. The Claude Code Analytics API, part of the Admin API, can supply them: historical data is retained, remains reachable through the API, and has no specified deletion period.

1. Get Admin API credentials, such as a Console Admin API key or an access token with the `org:admin` scope. A key scoped to a single workspace doesn't work.
2. List the days as UTC dates. Each request covers one day, named by `starting_at` in YYYY-MM-DD format, and that value stands for midnight UTC.
3. Follow `next_page` for each day until `has_more` is `false`.
4. Treat the current UTC day as unfinished. Activity typically shows up within 1 hour after it completes, and responses hold back anything newer than 1 hour to keep pagination consistent.

In this Python sketch, `get_json` is your own HTTP helper, which attaches the credentials and returns the parsed response body.

```python
from datetime import timedelta

URL = "https://api.anthropic.com/v1/organizations/usage_report/claude_code"

def backfill(get_json, first_day, last_day):
    day = first_day
    while day <= last_day:
        params = {"starting_at": day.isoformat(), "limit": 1000}
        while True:
            body = get_json(URL, params)
            yield from body["data"]
            if not body["has_more"]:
                break
            params["page"] = body["next_page"]
        day += timedelta(days=1)
```

Both arguments `first_day` and `last_day` are `datetime.date` values. A 90-day range takes at least 90 requests, and none of them is billed, because calls to this API are free.